Telling one Claude API Message Batch from another relies on a unique string returned when the batch is created with the beta Create a Message Batch endpoint. Neither the length nor the format of that string is fixed: both may change over time, which makes a parser or storage column built around today's pattern a risk. The string is found in the `id` field of the returned `BetaMessageBatch` object.